**Custom OpenTelemetry collector for Office agents**

A custom OpenTelemetry (OTEL) collector is an endpoint, run by an organization, that receives the full audit telemetry from Office agents, Claude's add-in for Microsoft Office applications. Routing telemetry there gives the organization complete control over retention, encryption, and integration with its SIEM (security information and event management system) or observability platform. The option is available to Claude Enterprise organizations and to direct-provider deployments, meaning those that use Amazon Bedrock, Google Vertex AI, or a gateway.